**On MCP over STDIO everything arrives on one pipe. How do I know which subscription a notification is for?**

Read the `_meta` object. SEP-2575, the Model Context Protocol proposal created 2025-06-18, says each notification delivered for an active `subscriptions/listen` subscription MUST carry that subscription's request ID under `io.modelcontextprotocol/subscriptionId`:

```json
{
  "jsonrpc": "2.0",
  "method": "notifications/tools/list_changed",
  "params": {
    "_meta": {
      "io.modelcontextprotocol/subscriptionId": "<original listen request id>"
    }
  }
}
```

The value is the JSON-RPC ID you used on the listen request. The tag exists so a STDIO client can demultiplex, meaning sort notifications from the single shared channel into the subscriptions they belong to. The SEP is a Final historical record, and the current MCP specification governs if it has changed since.